**Why a project's restrictions work before its approvals in Claude Code**

In a folder you haven't trusted, Claude Code treats the rules in the project's `.claude/settings.json` in two ways. Those that merely restrict, the `deny` and `ask` rules, aren't held back. Those that hand out capability, namely `permissions.allow` rules and `permissions.additionalDirectories` entries, stay inactive. What activates them is accepting the workspace trust dialog for that folder.